Priya, a backend developer, pays for a Claude subscription and logged into Claude Code with it weeks ago. Today she learned that Claude Code has been authenticating with an old key she had exported for a side project, and she is about to file a bug report.

What she found is intended behavior. When the `ANTHROPIC_API_KEY` environment variable holds an API key, Claude Code ranks that key above an authenticated subscription. This order is deliberate, so that users have flexibility in choosing how they authenticate: providing a key in the environment selects the key, and leaving the variable unset selects the subscription. The choice affects billing, because a key in the environment is charged at API pay-as-you-go rates. Priya can run `/status` inside Claude Code to see the active method, then remove the variable to get back to her subscription.